**Troubleshooting Claude Tag: the repository needs a tool the sandbox lacks**

*Symptom.* Claude Tag, working from a Slack thread on a GitHub repository granted to the channel, needs a tool such as a language runtime or a database client, and the tool isn't available in the session.

*Cause.* Each session runs inside an isolated sandbox, and that sandbox starts with a standard set of preinstalled tools. A repository can depend on something outside that set.

*Why another thread is no guide.* A second Slack thread is a second session with a separate sandbox. The two threads don't work in the same environment, even when both name the same repository.

*Fix.* Put the install commands for the missing tool in the repository's `CLAUDE.md`, the file at the repository root that holds instructions for Claude. Claude runs those commands when its work needs them.

*How the commands reach Claude.* Nothing has to be pasted into Slack. After Claude clones a repository into a session, three kinds of file load on the next turn: `CLAUDE.md`, `.claude/CLAUDE.md`, and `.claude/rules/*.md`. The install commands arrive as part of that guidance, without further prompting.

*Check the first message.* Loading follows the clone, and a session begins with no repositories checked out, cloning one only when the request names it. Name the repository in the thread's first message, for example by opening with `@Claude in acme/data-pipeline,` followed by the task. If Claude replies that the repository isn't configured, the problem is a different one: the repository wasn't granted for that channel, and an admin can verify GitHub access.